**Plan mode is ignoring approvals from my Claude Code mod. How do I get them working again, and can the mod still say no in the meantime?**

In Claude Code's plan mode, a mod that handles the `tool.check` event has no power to approve a file edit or any other call that isn't read-only. Blocking is unaffected, so the mod can still stop such a call while you're planning.

`PreToolUse` hooks have a matching restriction: apart from `ExitPlanMode`, their `"allow"` has no effect on calls that aren't read-only in this mode. You can lift the limit on both hook and mod approvals in either of two ways: approve the plan, or switch the session to another permission mode.